**`effort` ranges differ across Claude models**

The `effort` parameter on the Claude API, which scales a model's thinking and tool-use tokens, does not have the same range on every model. According to the Claude Cookbook's cost optimization guide (August 9, 2026), Opus and Sonnet accept `low` through `max`, with levels that include `low`, `medium`, `high`, `xhigh` and `max`. Haiku 4.5 does not take an `effort` parameter at all. The effort levels chart lists what each model supports.